**Q: Which Claude models can I pair with an MCP tunnel? We still have a few older ones in rotation.**

MCP tunnels on Claude Platform (research preview on the Claude API), which link a workspace to private Model Context Protocol servers, support twenty model IDs:

- Fable: `claude-fable-5-2`, `claude-fable-5-1`, `claude-fable-5`
- Mythos: `claude-mythos-5-2`, `claude-mythos-5-1`, `claude-mythos-5`, `claude-mythos-preview`
- Opus: `claude-opus-5-6`, `claude-opus-5-5`, `claude-opus-5`, `claude-opus-4-8`, `claude-opus-4-7`, `claude-opus-4-6`, `claude-opus-4-5-20251101`
- Sonnet: `claude-sonnet-5-6`, `claude-sonnet-5-5`, `claude-sonnet-5`, `claude-sonnet-4-6`
- Haiku: `claude-haiku-5-5`, `claude-haiku-4-5-20251001`

Check your older models against those exact IDs. Two of them carry a date suffix: `claude-opus-4-5-20251101` and `claude-haiku-4-5-20251001`.